Linked AWS accounts cover two Claude platforms within the account: Amazon Bedrock and Claude Platform on AWS. The link, made in Anthropic's Verification Portal, proves that the organization administers the account, so programs it is approved for can apply there. If Claude Platform on AWS is set up after linking, the **Refresh** button on the **Linked accounts** page verifies the account again and links the new Claude Platform organization. The organization can't undo that link itself. For Enterprise Frontier Safeguards (EFS), or zero data retention (ZDR) for end customers, on Amazon Bedrock, the link is started from AWS instead.